**Q: Once the attack rates dropped in testing, Anthropic considered Claude in Chrome safe enough for a wide release in August 2025, didn't it?**

A: It did not. In August 2025, Anthropic said that before making Claude in Chrome more widely available, it wanted to expand the universe of attacks it was thinking about and learn how to get the success rates of prompt injection attacks much closer to zero. Prompt injection hides malicious instructions in websites, emails or documents to trick an AI. Anthropic planned to get there by understanding more about current threats as well as those that might appear in the future. At that point the extension was a pilot with 1,000 Max plan users.